Video that appears in a Zoom meeting with incorrect colors, after being sent as raw data through the Windows Meeting SDK, points to a pixel format mismatch: BGR data went out where YUV was expected. Converting each frame to YUV420 before sending corrects it. This diagnosis comes from the "Send Raw Data (Virtual Camera & Microphone)" guide in the Zoom plugin of anthropics/knowledge-work-plugins, whose OpenCV route is `cv::cvtColor` with `cv::COLOR_BGR2YUV_I420`.